**Q: What does the commerce-builder review look at in my agent? I'd like to know before I run it.**

Step 1 of `/review-commerce-agent` (anthropics/commerce-agents) maps ten rows:

- Loop: who owns a conversation, whether one model, a router or a hand-off.
- Rules: where each rule lives.
- Tools: what each returns, and whether any places an order, charges or applies a change.
- Request: what varies within a conversation, where the cache marks are, and what turn two's usage reports.
- Content: what text reaches the model and what is done to it first.
- Writes: what id a write accepts and what caps it.
- Figures: what ties facts to a read.
- UI: how components reach the frontend.
- Sessions: where the principal is bound and what is kept.
- Evals: what runs before a change ships.